**We put our Claude Tag sessions behind a self-hosted Agent Proxy, so every request now comes from our own IP addresses, right?**

Not every request. You're right about the requests that the self-hosted Agent Proxy forwards: those leave from your organization's network, and the receiving service sees your network as the origin. Some requests, however, keep originating from Anthropic's network even with your proxy in place. GitHub traffic that the proxy relays is one example. Before you write or tighten a source-IP rule on a service, work out which of the two paths its traffic takes. A rule that admits only your own addresses won't match requests arriving from Anthropic's network.